`input_json_delta` is the delta type that carries Claude's search input when the Claude API tool search tool, which finds and loads tool definitions on demand, runs with streaming enabled. These `content_block_delta` events follow a `content_block_start` that opens a `server_tool_use` block with a `srvtoolu_...` id and a name such as `tool_search_tool_regex`.

```sse
event: content_block_delta
data: {"type": "content_block_delta", "index": 1, "delta": {"type": "input_json_delta", "partial_json": "{\"pattern\":\"weather\"}"}}
```

The stream then pauses while the search runs. A later `content_block_start` brings a `tool_search_tool_result` block containing a `tool_search_tool_search_result`, whose `tool_references` name the discovered tools, and Claude carries on using them.